`Your checkout has no branches (detached HEAD only), which cloud review can't bundle` is a Claude Code error from `/code-review ultra` and the `claude ultrareview` subcommand. To upload your repository for an ultrareview, Claude Code packages it as a git bundle, and a repository without branches or other refs can't be bundled. The review is therefore refused before the cloud session starts. This sequence produces such a checkout:

```bash
git init
git fetch <url>
git checkout FETCH_HEAD
```